**How does `orchestration_mode.py` know what to work on? Is there a prompt variable to edit?**

No edit is needed. Claude's Python orchestration mode example, which fans work out to parallel subagents, reads its task from the first command-line argument and falls back to a built-in task:

```python
task = (
    sys.argv[1]
    if len(sys.argv) > 1
    else "Explore the current directory, then give a thorough review: what it does, "
    "code-quality issues, and concrete improvements."
)
```

Only `sys.argv[1]` is read, so quote a multi-word task to keep it in one argument. With no argument, the script still runs and reviews the current directory: its purpose, its code-quality issues, and concrete improvements. Either way, the agents execute unsandboxed bash commands locally, so start it only somewhere you are comfortable exposing.